**Matching by timestamp is getting flaky. Is there a proper way to line up Anthropic's denial records with ours?**

Yes, use `reference_id`. In Inference hooks, a Claude Enterprise feature, your AI security server answers each governed request with a verdict and can return a `reference_id` with it. When the verdict is a denial, Anthropic records an `inference_hooks_request_denied` compliance activity, and that activity carries the `reference_id` your server sent.

So the value exists on both sides, provided you keep it. Store each verdict you return together with its `reference_id`. Later, read the denial activities from the Activity Feed and join them to your own records on that field. No guessing from clock times is needed.